A sales team keeps a wiki page of links to useful Claude conversations. One of the favourites is a pricing analysis that Ruth, an account executive, shared with the company. Ruth leaves next week, and her manager assumes the link will keep working because everyone was given access.

It won't. When a user is removed from a Claude Team or Enterprise organization, the remaining members can no longer access that user's chats. This applies to chat snapshots shared with the organization, so sharing doesn't keep Ruth's analysis available after her removal.

The manager shouldn't treat the link as a lasting record. Ruth's data will still be included in any data export that the organization's Primary Owner runs. On Enterprise plans, it stays subject to any configured custom data retention settings.